An engineer at a logistics company has just installed an MCP tunnel for Claude Enterprise with Helm so that dispatchers can query an internal shipment tracker from claude.ai. The rollout finished, but she can't tell whether the cluster has reached Anthropic at all.

The tunnel stack, meaning the components deployed in her cluster, records the answer in the log of its `tunnel-client` container. She lists the gateway pods in the `mcp-tunnel` namespace and searches that log:

```bash
kubectl -n mcp-tunnel get pods -l app.kubernetes.io/component=gateway
kubectl -n mcp-tunnel logs -l app.kubernetes.io/component=gateway -c tunnel-client --prefix --tail=-1 |
  grep -E "relay authenticated|at capacity"
```

A `relay authenticated` line is the result she wants. It means that Anthropic accepted the connect token that her deployment presented.